New to a travel-itinerary project built on Claude, a developer is about to write a test harness from scratch so he can start tuning prompts. The repository is two years old, and he has not looked through its scripts folder.

The `/claude-api hillclimb` flow, which improves an app by rerunning a fixed eval after each change, calls for a search before any building. The codebase may already hold a runner or wrapper for the eval that persists what the loop needs for each case: the full transcript, `model`, `usage` (input, output and cache token counts) and the grade dict. If so, there is nothing new to build.

Next, he runs the eval once. That confirms it works and shows the shape of its output. If a teammate has a recent results file handy, he can work from that file in place of a fresh run.